Ben leads a small engineering team and is writing onboarding notes for Claude Code. Two developers gave him different numbers for when their long conversations got summarized, and he wants a single figure to put in the notes.

No single figure applies to everyone. Automatic compaction, the pass in which Claude Code replaces a long conversation with a structured summary, runs at a point that depends on the model and the configuration. The default auto-compact thresholds differ per model, so two developers using different models can see compaction at different sizes. Configuration can move the point too: someone who ran `/autocompact` with a token count, such as `/autocompact 500k`, has set their own level. Ben's notes should say that the boundary varies, and that `/context` shows each person's actual usage.